Claude Tag, Claude working in a team's Slack channels on Team and Enterprise plans, lacks certain controls that admins sometimes look for. The ones that aren't available include third-party deployment, renaming the app, per-user spend caps, and session-length enforcement. These four are not the complete list. For spending, the limits that do exist are set per organization and per channel.